**Questions and answers: OAuth clients and methods for MCP tunnels in Claude Enterprise**

*When does a tunneled MCP server need my own OAuth client?*
You need one when the authorization server accepts neither dynamic client registration nor Claude's OAuth client. Claude's client uses a Client ID Metadata Document.

*What does registering it involve?*
Register the client with the authorization server, give it the callback URL `https://claude.ai/api/mcp/auth_callback`, and write down the client ID.

*Which client options go with Tunnel OAuth configuration?*
Tunnel OAuth configuration is the connector setting that stores the OAuth endpoint URLs. Use it with dynamic client registration or with a client of your own. At the moment the Owner switches it on, **Your own OAuth client** becomes the form's selection.

*What is split metadata?*
It is the alternative method. The two metadata documents, the authorization server's metadata and the MCP server's `/.well-known/oauth-protected-resource`, give browsers one hostname and give Claude a tunnel hostname. It suits you when no case for Tunnel OAuth configuration applies: no clients on your network read either document to sign in, you can edit both, you accept tunnel hostnames in them, and the server doesn't add its own issuer to the redirect after sign-in.

*What does split metadata change for other software?*
The `issuer` changes for each application that validates it. Members who are already connected might also need to connect again.

*Can either method work without a route to the authorization server?*
No. Both need the route, and afterward you complete just the one that you picked.

*Does that route need a connector or a port?*
It needs no connector, and its URL has no port. For a route named `auth`, joining the name to the tunnel domain on the tunnel's claude.ai page yields a URL like `https://auth.abc123.tunnel.anthropic.com`.